Every Monday, event planner Gareth opens Cowork and pastes the same long instructions for formatting a vendor summary. He would like them to be present already, both when he works by hand and when a scheduled Cowork session runs without him.

Reusable instructions of this kind are a skill, and Cowork gets its skills from the claude.ai account. Both interactive and scheduled Cowork sessions load the skills enabled for that account, synced at session start. Gareth manages those skills here:

```text
https://claude.ai/customize/skills/yours
```

Once the vendor-summary skill is enabled for his account, the Cowork sessions he starts afterward load it, and so do the scheduled ones. Saving the skill only in `~/.claude/skills/` on his computer wouldn't work, because Cowork sessions don't read that folder.